**Q: I thought plugin skills in Claude Cowork were fixed. After all my corrections on this recon, is there a way to keep them for next time?**

Plugin skills aren't fixed. A plugin skill in Claude Cowork is a starting point, and you can customize it with your own practices and expertise. You can also save the work you've just completed as a skill of your own. One prompt covers either route:

```
Make what we've done in this task so far into a skill, or edit the /journal-entry skill with my feedback.
```

Here `/journal-entry` is the Finance plugin's skill for preparing entries. After a few minutes of conversation, the skill runs with your standards from then on.